An agent built on the Claude Agent SDK is given the names and descriptions of the skills it can call and the subagents it can start, although your prompt never listed them. It also receives the CLAUDE.md files that `settingSources` loads, the active output style's instructions (in the main conversation), any `additionalContext` text returned by hooks, and the `Co-Authored-By` trailer and pull request footer defined by the `attribution` setting. Claude Code delivers each of these by adding text to the conversation, and that text is called a system reminder.